# Runbook: Claude Code cloud session failures

Use this runbook when a Claude Code cloud session or a cloud scheduled task reports an access or session error. Match the exact text first, since several of the cases share the status `403`.

**Case 1: `403` with `x-deny-reason: host_not_allowed`**
Applies to cloud sessions and cloud scheduled tasks. Classify it as a network error.

**Case 2: `403` with `Access restricted by network policy. Contact IT Administrator.`**
Also applies to both cloud sessions and cloud scheduled tasks, but the topic is different: Claude API calls are being blocked. If the session runs behind a self-hosted Agent Proxy, use the guidance on Claude API errors for programs in a session.

**Case 3: `403` with `GitHub GraphQL is not available from Claude Code sessions`**
Seen in a cloud session. The GitHub proxy is the component concerned, and the message means that GitHub GraphQL is unusable from inside the session.

**Case 4: other cloud messages filed as network errors**
These include `ENOTFOUND` with `In this cloud session a host fails to resolve like this`, `Couldn't load the history of cloud session`, and `The cloud environments service returned an empty response`.

**Related case: sessions lost while offline**
Claude Code may report `N sessions ended while this machine was offline — the environment was cleaned up on the server and can't be resumed.` Do not plan on resuming them. Their server-side environment no longer exists.